**Quieter logs and a longer drain on the tunnel proxy?**

*Two ops tweaks: fewer log lines, and more time for requests to finish when the proxy stops. Configurable?*

Both are configurable on the MCP tunnel proxy (MCP tunnels on Claude Platform, research preview). `log_level` controls verbosity and accepts `debug`, `info`, `warn` or `error`; leave it unset and you get `info`. `shutdown_timeout` sets how long the proxy waits for in-flight requests during graceful shutdown, with a default of `30s`.

```yaml
log_level: warn
shutdown_timeout: 60s
```

That example picks `warn` logging and doubles the wait. Put these fields in `/etc/mcp-gateway/config.yaml` for Compose, or supply them through `gateway.config.*` values for Helm.